**We watch plugin events for changes. If I flip the default on a marketplace holding 200 plugins, will that flood us with 200 events?**

You get one. In the Claude Enterprise Plugins API, changing a marketplace's default installation setting is recorded as a single `marketplace_updated` event, however many plugins inherit the new value. There are no per-plugin events, and no plugin's `updated_at` changes, so a watcher keyed on either of those will miss the change.

The call, `POST /v1/organizations/plugin_marketplaces/{marketplace_id}`, returns the marketplace. It works on organization-owned marketplaces of both kinds: those whose source is `manual` and those synchronized from a repository. A member's personal marketplace returns `403`, so leave those out if your script iterates over several marketplaces.